`skipWebFetchPreflight` controls a check that Web Fetch makes in Code sessions of Claude Desktop on third-party (3P). Web Fetch checks each domain against Anthropic's blocklist, and it fails if it can't reach `api.anthropic.com`. Setting `skipWebFetchPreflight` to `true` lets Web Fetch fetch pages without that check, which means the domains are no longer compared with the blocklist.